Skipping a generation doesn't skip that generation's migration work. A team going directly to Claude Haiku 5.5 from a 3-series Haiku model begins with the full list written for Claude Haiku 4.5 users, including recounting tokens and configuring adaptive thinking, and then adds the items unique to its older starting point. This order applies to Claude Haiku 3 and Claude Haiku 3.5, both of which are retired on Amazon Bedrock, on Claude Models on Google Cloud (Google managed), and on the Claude API.